Four common adjustments to Claude's web searches each map to an optional field in the Messages API. To cap how many searches run, set `max_uses`. To draw results solely from chosen sites, use `allowed_domains`; to keep certain sites out, use `blocked_domains` instead, since the two cannot be combined. To tailor results to where a user is, supply `user_location`. All of them sit beside a versioned `type` and the name `web_search` in the web search tool definition:

```json
{
  "type": "web_search_20250305",
  "name": "web_search",
  "blocked_domains": ["untrustedsource.com"],
  "user_location": {"type": "approximate", "country": "US"}
}
```